Claude Science is a standalone application from Anthropic for macOS and Linux. It runs a local daemon, meaning a background process on the machine where it is installed, and shows its user interface in the browser. Anthropic compares this arrangement to a Jupyter notebook: the model is the same, but in Claude Science the agent is driving.